**Case study: a logistics software vendor reads two launches from one week**

A vendor sold a route-planning app that called the Claude API, and separately ran agents for its own operations. In November 2026 its platform lead evaluated two launches and kept them apart, since one concerned billing and the other hosting.

**The customer-facing app.** Several customers already had their own Claude organizations and wanted the app's Claude usage on their own bill. Linked billing, launched in beta on November 17, 2026 with the beta header `user-profiles-billing-2026-10-01`, addressed this. The lead first sorted customers by eligibility, because the feature worked for those whose organization paid Anthropic directly for API usage. Engineers then planned for a per-request choice: once a customer had linked their organization, each call to `/v1/messages` or `/v1/chat/completions` set `billing_policy` to choose who paid. The lead also noted that customers held two controls in the Claude Console, a spend cap for the app and the ability to unlink it.

**The internal agents.** The operations team wanted its agent stack to run in the company's existing data center. Self-hosted Claude Managed Agents, launched on November 12, 2026, went further than self-hosted sandboxes: the whole Managed Agents service ran on the organization's infrastructure, and agents, sessions, and session history were stored there. One point needed correcting in the team's plan. The server still sent model requests out to a provider of the organization's choosing, with Anthropic as the default.

**First steps.** For Linked billing, engineers started on the request changes. For self-hosting, the lead wrote to the company's Anthropic account team, which was the route for requesting access.